**Practice incident review: a rewritten branch and a push that never landed**

This fictional review concerns a server running self-hosted Claude Managed Agents, where agents work on Git repositories cloned into their session sandboxes.

*Configuration at the time*

```yaml
git:
  allowed_hostnames:
    - github.com
  allowed_push_refs:
    - refs/heads/agent/
```

These settings let agents clone from GitHub and push to anything under `agent/`, because the trailing `/` covers every branch beneath that prefix. `agent/fix-tests` qualifies, and `main` does not.

*Event 1: lost history.* Two engineers kept long-running work on `agent/parser-rewrite`. An agent force pushed to that branch and earlier commits disappeared from its history. The server permitted this, since an agent can force push to any allowed branch. Only the Git host can block a force push, and nobody had protected the branch on GitHub.

*Event 2: work reported as saved.* An on-call engineer read the server's `git push ref` log line for a later session, saw an `outcome` of `ok`, and closed the ticket. GitHub had rejected that push. The `ok` value can appear even when the host refuses the push.

*Contributing factor: a thin prompt.* The first prompt named no target branch. An agent learns the allowed branches from the server only after a push has been refused. The prompt also never asked for a fetch, and the server doesn't refresh a session's clone, so the agent worked without the engineers' newer commits.

*Actions*

1. Protect important branches on GitHub itself.
2. State the target branch in every prompt, and instruct the agent to fetch newer commits.
3. Look at the branch on GitHub before marking an agent's work as saved.